**If I register a tracer provider and touch no other setting, how does Anthropic SDK tracing behave?**

With no OpenTelemetry options in code and no related environment variables, the Anthropic SDK uses these defaults:

| Setting | Default |
| --- | --- |
| Spans (`open_telemetry`) | On |
| `propagation` (trace context and baggage headers) | On |
| `traces.content_mode` | `metadata_only` |
| `traces.max_content_bytes` | 0.75 MB per span |
| `conversation_id` | None |
| `tracer_provider` | The one your application registered |

In practice, your requests are traced and the spans go to your registered provider, but they omit prompts and responses and aren't linked into a conversation. To raise or lower the content limit, set `traces.max_content_bytes`. The names above are the Python spellings, and `propagation` is an option in every SDK except C#.